Late in July, the owner of a bike shop sees that sales seem to have fallen by about a fifth since June, and he starts thinking about cutting a mechanic's hours. The drop is false, because June was a full month and July isn't finished.

The gotchas file of the report-builder skill in Anthropic's Small Business plugin warns about this comparison and says owners have made staffing decisions off the mistake. Its bad example reads:

```
Sales — USD 21,400, down 19% vs. June
```

The honest version labels the figure as month-to-date through a given day and compares it with the prior month through that same day:

```
Sales — USD 21,400 month-to-date through Jul 27
        (June through the 27th: USD 19,800, up 8%)
```

The data is identical in both, yet the conclusion flips from a decline to growth.